# Where web_fetch may get its URLs in Claude Managed Agents

An agent created with `POST /v1/agents` (Managed Agents, in beta; send `managed-agents-2026-04-01` in the `anthropic-beta` header) can limit where its built-in `web_fetch` tool finds URLs to fetch. The setting is `url_sources`, on the `web_fetch` entry in the `configs` array of `agent_toolset_20260401`. Omitting it allows every source. It has three fields.

**`user_input`** covers URLs in the text of user messages. It is a plain switch with two values, `"all"` (the default) and `"none"`, written as a string or as an object such as `{"type": "none"}`. It has no list form.

**`server_tool_results`** covers URLs that appear in results from `web_search` and `web_fetch`. Besides `"all"` (the default) and `"none"`, it takes an `only` or `except` list, in which every name has to be `"web_search"` or `"web_fetch"`.

**`client_tool_results`** does the same for custom tools, and its lists name custom tools from the same `tools` array.

An `except` list works by exclusion: the results of every tool supply fetchable URLs apart from those of the tools it names.

```json
{
  "name": "web_fetch",
  "url_sources": {
    "user_input": "none",
    "server_tool_results": {
      "type": "except",
      "tools": [{"type": "tool_reference", "name": "web_fetch"}]
    }
  }
}
```

With this entry, links from `web_search` results and custom tool results stay fetchable, while links in user messages and in `web_fetch` results do not.

The `except` list holds between 1 and 128 entries, and no name may repeat. An empty list is rejected, so write `"all"` when nothing should be excluded. In both `only` and `except` lists, a `tool_reference` name is 1 to 128 characters and is matched exactly, which makes `Web_Fetch` a different name from `web_fetch`.